Three different functions in a theatre ticketing back office can send Claude's requested commands to the shell, and only one of them writes any history, after the command returns. When a seat-map import hung on opening night, the history showed nothing about it.

An application that implements the Claude API's bash tool (`bash_20250124`) executes the commands itself, so the audit trail is its responsibility. Two rules fix this back office. All commands should pass through a single wrapper, so that no path skips the record. That wrapper should write twice: the command before it runs, and the output after it completes.

The order matters because a command that hangs or breaks the session never reaches the second write. The first write has already happened by then, so the stuck import would still have left a record naming the command.